**Q: Claude Code installer dies with `syntax error near unexpected token '<'`. Bug in the script?**

That error means the install script URL returned HTML, a web page, where a script was expected, and your shell tried to run the markup. The same cause appears under several wordings:

- `syntax error near unexpected token '<'`
- `< was unexpected at this time` in CMD
- `The term 'System.Xml.XmlDocument' is not recognized`
- `Invoke-Expression` or `iex` parse errors that quote HTML tags or CSS
- `ParserError` with `ParseException`

Treat any of these as one problem during a Claude Code install: what was downloaded is HTML and not the install script.